A jewellery seller is shown an edited still of a model wearing her new earrings, and her reaction won't fit a menu: the angle is right, the light is too cold, and the left earring hangs oddly. The QuickDesign skill, in the quickdesign plugin of the anthropics/claude-plugins-community repository, plans for this moment. Its `confirmation-rules.md` reference tells Claude not to call `AskUserQuestion`, the tool that shows a clickable picker of 2-4 options, for open-ended approval where the user might want to type custom feedback. Its example is "does this banana look right?", where "banana" means a Nano Banana image edit. The reference grants that the picker's free-form `Other` field is fine, but says the content of such feedback is more nuanced than 4 buttons. Claude is to use a normal prose pause instead: ask in ordinary text, include the image's file path or URL, and let her type her answer.